Whether a problem has happened before and whether an earlier fix held are separate questions in the claude-for-manufacturing plugin's contract for nonconformance reports (NCRs). The second question belongs to `recurrence`. The first is answered by a number: how many earlier NCRs turned up on the same part, defect, process or supplier, regardless of what `recurrence` says, and not counting any NCR whose part label failed the dataset's NCR-to-work-order check. That required integer is `prior_ncrs_found`.